**Q: I'd rather not write a script to fix one line in my agent's memory. Can I do it from the terminal?**

Yes, the `ant` CLI has commands for this. Memories in a Claude Managed Agents memory store (beta) are handled under `beta:memory-stores:memories`:

- `ant beta:memory-stores:memories retrieve` fetches one memory, always at its latest version.
- `ant beta:memory-stores:memories update` modifies an existing memory by ID, changing its `content`, its `path`, or both.
- `ant beta:memory-stores:memories create` adds a memory at a given `path`.

For a one-line fix, run `retrieve` to see the current text and then `update` to write the correction. Don't reach for `create` in that case, since creating a memory does not overwrite an existing one.